**Q: I'm new to privacy work and reading through the claude-for-legal repo. What's the difference between a "baseline" law, a "sector overlay" and an "AI regime" in the gap analysis skill?**

These are three of the six rough categories that the reg-gap-analysis skill in the privacy-legal plugin uses when scoping a new regulation. A baseline data-protection or privacy law gives broad coverage of a jurisdiction's personal data practices. A sector-specific overlay applies to a particular area, and the skill names health, finance, children, education and employment as examples in an open-ended list. An AI-specific regime concerns automated decision-making, and covers transparency, impact assessments or governance for it. Once a regulation is placed, the skill tells Claude to research the currently operative requirements for that category.